**Q: Claude won't search the web for anyone in our agency. Is it broken?**

Most likely nobody has turned it on yet. In Claude for Government, the **Web search** setting is off by default. An administrator enables it on the **Config** page of the admin portal, under **Integrations**. When you switch it on, the portal asks you to acknowledge a short description of how search works. Once enabled, the setting lets Claude search the web in two products, Claude Desktop and Claude Code. Expect approval prompts afterward as well, because the companion setting **Require approval for each search** starts out on.